**Finding the current MCP server example for Claude Managed Agents**

Anyone who wants the current code for an MCP server that works with Claude Managed Agents, the runtime Anthropic hosts for stateful agents that use tools, should look in the Claude Quickstarts repository on GitHub:

```
https://github.com/anthropics/claude-quickstarts/tree/main/managed-agents/mcp-server-typescript
```

That directory holds the Managed Agents MCP server, the same example that anthropics/claude-cookbooks previously kept under `managed_agents/cma-mcp` before it was relocated.